Allowing Claude a long streamed response, up to 64000 output tokens for example, is a matter of configuring the request parameters first. In the Claude API Rust SDK, the limit lives on the params value, and the method that sets it is `max_tokens`. Once `let params = params.max_tokens(64000);` has run, the updated params go into `create_stream`.

```rust
let params = params.max_tokens(64000);
let mut stream = client.messages().create_stream(params).accumulate().await?;
let message = stream.final_message().await?;
```